**Q: Which URL and HTTP method list local sessions in the Claude Compliance API? Do I need to POST a body?**

No body is needed, because listing local sessions is a GET request. Send it to `https://api.anthropic.com/v1/compliance/apps/sessions/local`. The List local sessions endpoint returns sessions across the organizations your key may read, ordered by `created_at` descending, so the newest come first.

The simplest valid call carries headers only, with no query parameters. Every query parameter is optional: the `created_at` filters (`gt`, `gte`, `lt`, `lte`), `updated_at.gte`, `limit` and `page`. When you omit `limit`, it defaults to 100 results, and its maximum is 500.